**Q: I added srt as a local dependency of my project, and the project directory is writable in the sandbox. Where it's installed makes no difference to security, does it?**

It does make a difference. Anthropic Sandbox Runtime (srt) should be installed outside every allowed write path. A copy in `<project>/node_modules/`, with the project writable, can be rewritten by a sandboxed command, and the next `srt` run there executes the rewritten result unsandboxed.

Two placements avoid this: a global prefix that lies outside the allowed write paths, or `npx` run from outside the project. The global install command is:

```bash
npm install -g @anthropic-ai/sandbox-runtime
```

A copy of srt that is compiled into an application is unaffected by this problem.